**Where do I control who can use Claude Tag? I can't tell whether it's a per-person thing or a per-channel thing.**

Both levels exist, and they govern different things. Claude Tag, the Slack surface in beta on the Team and Enterprise plans, is granted to members through Member Access. That grant is role-based, the same as for any other Claude surface.

Claude's access to Slack channels is a separate choice, made channel by channel. A Primary Owner or Owner selects the channels Claude gets access to. In practice you make two decisions: which roles get the surface through Member Access, and which individual channels Claude is granted. This lets you place Claude Tag where a group's daily work already happens instead of in every channel by default.